`source`, `title` and `search_result_index` describe a whole `search_result` block, so they are identical on all Claude Messages API citations of that block, however many text blocks it holds. If "API Documentation" at "https://docs.company.com/api-guide" is cited once for authentication and once for error handling, those three fields match in both `search_result_location` objects. An application that needs the specific passage must read `start_block_index`, `end_block_index` and `cited_text`, which change according to the blocks of the `content` array that each citation covers.